Hundreds of small maintenance tickets pile up at a farm-equipment telematics vendor, and its coding agent runs Claude Opus 5.5 at the default setting. The developer wants to see how far one dial moves price and quality.

That dial is effort. In Anthropic's 134-task coding benchmark on Claude Managed Agents (October 21 to 23, 2026), Claude Opus 5.5 alone marked both ends of the reported results:

| Effort | Passed | Per attempt | Per passed attempt |
| --- | --- | --- | --- |
| `medium` (default) | 72.1% | $4.78 USD | $6.63 USD |
| `low` | 63.0% | $1.84 USD | $2.92 USD |

Dropping to `low` cost 62% less (95% interval 59% to 64%) and passed 9.1 percentage points fewer (5.0 to 13.3). These are token costs at list prices and exclude session runtime. The developer can try `low` on tickets where fewer passes are acceptable.